Every other Friday, the owner of a cleaning service spends hours making sure her crew gets paid correctly, and she is wary of any software that might send money without her seeing it. The partner statement about Gusto, published in Anthropic's announcement of new Claude for Small Business integrations, describes how payroll prep is handled.

According to that statement, Claude for Small Business works with Gusto in four steps. It confirms there is cash to cover the payroll run, pulls the hours, flags anything off, and stages the run. The statement's reasoning is that payroll has to be right every time and that getting there eats hours an owner would rather spend on the business. On control, it says: "You still review and approve before any action is taken."